**Q: Traffic numbers in the single-agent-loop-kit support-desk plan: where from?**

A: They come from the example's traces. In the plan for the `as-tool` run, audited 2026-10-09, the traffic and token numbers behind each agent's verdict were produced by running `traces/traces.jsonl` through `coupling_map.py`. That file holds 200 traces with 322 subagent calls, dated 2026-09-01 to 2026-09-02. Figures in the verdict table, such as shipping following orders in 96 of 96 traces with shipping, or account reading ~1,060 input tokens per call, rest on it. The plan names `single-loop/inventory.tsv` as the backing record.